**Separate workspace or separate organization for PHI?**

*To keep PHI away from EFS, can't we put it in its own workspace and enable EFS only on the others?*

The split is made between organizations. To keep protected health information (PHI) out of Enterprise Frontier Safeguards (EFS) on Claude Platform, run your customers' traffic through two organizations. The current organization goes on carrying the traffic that includes PHI and doesn't get EFS. A second organization carries the traffic without PHI, and that is where you set up EFS and onboard customers. The second organization is set to **Customer use**, and it is distinct from your internal organization.